**Troubleshooting a design spec in Claude Cowork**

These entries apply when Claude Cowork assembles one design spec from threads, notes and screenshots.

**I can't add the Design plugin.** If an admin manages plugins and this one isn't available yet, skip it. The prompt that assembles the spec runs without the plugin.

**I want Claude to work directly in Slack, Notion or Figma.** Each tool needs its own connector, and permissions and access stay under your control. Slack gives Claude the project channel and DM threads where decisions were made. Notion supplies meeting notes and the PRD draft, and it is how the finished spec gets written back to the project page. Figma, which is optional, provides exploration frames and screenshot annotations.

**The draft doesn't match our review template.** State the section order in the prompt, for example problem, goals, constraints, proposed solution, open questions, and out of scope.

**Reviewers keep reopening settled decisions.** Tell Claude to quote where each existing decision came from, so the spec shows what was agreed in Slack.

**A conflict only came up during the review.** Ask explicitly for contradictions to be flagged, and they surface beforehand.

**The structure and tone don't sound like our team.** Place a spec you like in the working folder, the local folder that Claude reads from. Claude matches the example's structure and voice.

**I don't know which parts of the draft to check first.** Add this phrase to the prompt, then begin your review at the flagged passages:

```
flag anything you're not confident about
```